A HIPAA Safe Harbor mode is one of the features advertised by a pseudonymisation plugin on the Claude marketplace. The plugin swaps patient identifiers and personally identifiable information (PII) for labelled tokens, can restore them, and says that it runs on-device. Its name is Redacta, and the mode appears in its listing at claude.com/marketplace/plugins/redacta.